`GET /v1/organizations/analytics/plugins` is an Analytics API endpoint available on the Enterprise plan. It returns install counts and invocation counts per plugin and per day, across both Claude Code and Cowork. The counts can be grouped by user or by RBAC group. Any plugin activity that reaches Anthropic without a plugin name is collected in a single aggregate `third-party` row.